**I've written plenty of change records. Am I right that the template in the Operations plugin's change-request skill keeps impact and risk in separate tables?**

Yes, they are separate in the change-request skill of Anthropic's Operations plugin (repository anthropics/knowledge-work-plugins). The Impact Analysis table rates four areas, Users, Systems, Processes and Cost, as High, Med, Low or None, with details for each. The Risk Assessment table lists each risk with its likelihood, its impact (both H/M/L) and its mitigation:

```markdown
| Risk | Likelihood | Impact | Mitigation |
|---|---|---|---|
| [Risk] | [H/M/L] | [H/M/L] | [How to mitigate] |
```

Before both tables comes Business Justification, which explains why the change is needed, such as cost savings, compliance, efficiency or risk reduction.